**Worked example: filling in a /sprint-planning template**

The /sprint-planning skill in Anthropic's product-management plugin (repository anthropics/knowledge-work-plugins) drafts a Markdown sprint plan. The names and numbers below are invented to show how the template's parts fit together.

A plan starts with its goal. The skill's tips recommend one clear sprint goal and hold that a sprint whose goal can't be stated in one sentence is unfocused. This team writes: "Customers can export their reports."

Capacity comes next. The template lists each person's available days, allocation in points or hours, and notes such as paid time off (PTO) or on-call, then a total row.

```markdown
### Capacity
| Person | Available Days | Allocation | Notes |
|---|---|---|---|
| Ana | 10 of 10 | 12 points | |
| Ben | 7 of 10 | 8 points | PTO |
| **Total** | **17** | **20 points** | |
```

The backlog uses three priorities: P0 means "must ship", P1 means "should ship" and P2 means "stretch". Every item carries an estimate in points, an owner and its dependencies.

```markdown
### Sprint Backlog
| Priority | Item | Estimate | Owner | Dependencies |
|---|---|---|---|---|
| P0 | Export button | 8 pts | Ana | None |
| P1 | Export history | 5 pts | Ben | None |
| P2 | File naming options | 2 pts | Ana | None |

### Planned Capacity: 20 points | Sprint Load: 15 points (75% of capacity)
```

The last line states planned capacity and sprint load in points, with load as a percentage of capacity. Here 15 of 20 points is 75%, inside the 70-80% range that the skill's tips advise planning to, because the team will get interrupts.